Creating a file, editing it and deleting it all leave a trace in a Claude Managed Agents memory store, the public beta feature for text that persists across sessions. Those three kinds of change are labeled `created`, `modified` and `deleted` in a field named `operation`. A developer can use the resulting history to audit what changed, to roll back to a point in time, or to redact earlier content. Each entry in that history is an immutable snapshot called a memory version, with an ID prefixed `memver_`.